The Claude API alias plays a different role depending on model generation. Before the 4.6 generation, an alias is a convenience pointer that resolves to the model's dated ID. From the 4.6 generation on, IDs carry no date, and the alias just repeats the ID: Claude Opus 5.6 is `claude-opus-5-6` in both roles. Dated or dateless, every Claude model ID refers to a pinned snapshot.